**Q: For one request I want Claude to see my tools but call none of them. Is there a switch? And what else can that switch do?**

The switch is `tool_choice`, a Claude Messages API parameter that controls whether Claude calls a tool. For your case, send `"tool_choice": {"type": "none"}`. It has four types:

| Type | Effect |
| --- | --- |
| `auto` | The default. Claude decides whether to call a tool. |
| `any` | Forces a call to one of the provided tools. |
| `tool` | Forces a call to the tool you name. |
| `none` | Prevents tool calls. |

The forcing types, `any` and `tool`, have limits. Some models, including Claude Opus 5.6 and Claude Sonnet 5.6, return a 400 error for them, and no model accepts them with manual extended thinking (`thinking: {"type": "enabled"}`).